**Q: My understanding is that once the Monday report is scheduled, I don't have to answer or confirm anything for it to show up. Correct?**

Correct. The report-pack skill in Anthropic's Small Business plugin tells Claude not to ask the owner anything on a scheduled run, because scheduled means the report arrives without the owner in the loop. Each scheduled run builds the report pack, adds the business pulse snapshot and delivers the briefing with no questions, no re-confirmation and no new offer of a schedule. The closing suggestions for next steps are also reserved for interactive runs and never appear on scheduled ones. In the skill's words, "A scheduled report that asks the owner anything has stopped being scheduled."